How should a self-hosted Claude Managed Agents server authenticate to HashiCorp Vault once `secret_store.type` is `hashicorp_vault`? The answer is a single method out of three, never a combination. With an AppRole role ID and a file containing its `secret_id`, fill in `secret_store.approle.role_id` and `secret_store.approle.secret_id_file`, both mandatory for `approle`. With a Vault role bound to the server's service account, use `kubernetes`, which needs `secret_store.kubernetes.role`. If a separate process such as Vault Agent maintains a current Vault token in a file, give that file's path in `secret_store.token_file`.